**Decision guide: which MCP notification field carries your information?**

Several notifications in Model Context Protocol (MCP) version 2026-07-28 have room for descriptive content. The right field depends on what you need to say.

**You are the client and want to explain why you abandoned a request.** Send `notifications/cancelled` and fill in `reason`, an optional string that MAY end up in a log or in front of the user. Identify the request with `requestId`, which MUST be the ID of a request that the client previously issued. Typical params are `{ "requestId": "123", "reason": "User requested cancellation" }`.

**You want to show how far a long-running request has come.** Use `notifications/progress`. The number in `progress` reflects the work done so far and should go up whenever progress is made, whether or not the total is known.

**You know the size of the job.** Add `total` to the progress params. It is optional and gives the count of items to process or the total progress required.

**You want to describe the current step in words.** The optional `message` string in the progress params describes the current progress.

**You are the server and have diagnostic content to log.** The `data` field of `notifications/message` has the type `unknown` and takes any JSON serializable value, from a simple string to an object. Of the fields here that hold descriptive content, it alone accepts structured data, since `reason` and `message` are strings. Keep in mind that `notifications/message` is deprecated as of protocol version 2026-07-28.